Amara maintains a connector that links her company's ticketing system to Claude. She plans to give its tools clearer names this afternoon, while support agents have conversations open, and she wonders when Claude will notice the new names. The company deploys Claude Desktop with a third-party provider.

For third-party deployments, Claude Desktop v18.35363.2 (2026-12-04) changed connector calls to deal with renaming. After a connector renames its tools, a person's next message usually picks up the new names. Amara can tell agents on that version to send another message once her change is live. She should keep the word "usually" in her announcement, since the pickup on the next message is the typical result and is not guaranteed every time.